**I never gave my tool a name. What string will Claude use to call it?**

*Total beginner here. I only passed `GetWeather.class` to `addTool()` on the beta `MessageCreateParams` builder.*

It will be `get_weather`. The Anthropic Java SDK starts from the simple name of your tool class and converts camel case to snake case, so words are joined by underscores and every letter ends up lowercase. Claude's tool calls carry that derived name, and it is the value you get from `toolUseBlock.name()` on a `BetaToolUseBlock`. Compare against the converted form when you decide which tool to run:

```java
if ("get_weather".equals(toolUseBlock.name())) {
    GetWeather tool = toolUseBlock.input(GetWeather.class);
}
```

Annotating the class with `@JsonTypeName` replaces the derived name with the value you supply.